**Q: How many codes should one outpatient visit end up with? My drafts keep running long.**

Anthropic's icd10-cm-skill, from the Claude for Healthcare plugin, states that a correctly coded outpatient encounter is short, usually 1 to 4 codes. It reads a longer draft as a sign that the patient's problem list is being coded rather than the encounter itself.

The fix it gives is to go through the draft and cut anything that wasn't actually evaluated, managed or treated at this visit. The figure of 1 to 4 is described as usual, so it works as a check on the draft: when the list runs past it, each ICD-10-CM code needs to be tested against what happened at the visit.